**Opening a Managed Agents session with the user's first question**

Suppose a customer asks "Where is my order #1234?" and the application creates a Claude Managed Agents session to handle it. The question can be included in the creation call itself: wrap it in a text block, place that block in the `content` of a `user.message` event, and put the event in an array in the beta Create Session body. The field that holds this array is `initial_events`.

```json
{"initial_events": [{"type": "user.message", "content": [{"type": "text", "text": "Where is my order #1234?"}]}]}
```